An identity administrator wants Claude project activity for the sales group, but all he has on file is the group's plain UUID. He also wonders about a colleague who left that group at noon.

The `filter[]` parameter of Get Project Usage, the beta Claude API endpoint `GET /v1/organizations/analytics/projects` (Claude Enterprise plan, `read:analytics` key scope, new projects experience), accepts his value. For `rbac_group_id`, it takes either a bare group UUID or the tagged id (`rbac_group_...`) that responses and the spend-limits API emit, written as `filter[]=rbac_group_id:{id}`. The other two dimensions take tagged ids: `chan_...` for `project_id` and `user_...` for `user_id`.

The colleague is included for that day. A group filter uses time-of-usage attribution, meaning that it matches users who held the group at any point during each covered UTC day.